Five Zoom webhook events get their own handler in the Express.js example of the Zoom plugin in Anthropic's knowledge-work-plugins repository. Four concern meetings (`meeting.created`, `meeting.started`, `meeting.ended`, `meeting.participant_joined`) and one concerns recordings (`recording.completed`). Each is a case in a switch statement:

```javascript
case 'meeting.started':
  handleMeetingStarted(payload);
  break;
```

Event names outside that list are only written to the log as unhandled. The function doing this routing is `handleEvent(event, payload)`.